An identity engineer at a retail chain finds groups in the company's Claude organization that she doesn't recognize. Both human admins and automated provisioning manage groups there, and she wants one history that covers the two.

The Claude Compliance API supplies it through `GET /v1/compliance/activities`. `group_created` and `group_deleted` are recorded whether an RBAC (role-based access control) admin or SCIM provisioning created or deleted the group. `group_member_added` is recorded when one or more members are added, so a single event can cover several people.

```http
GET /v1/compliance/activities?activity_types[]=group_created&activity_types[]=group_deleted&activity_types[]=group_member_added
```

Admin reads are logged as well: `group_list_viewed` when an admin views the list of RBAC groups, and `group_member_list_viewed` when an admin views the members of an RBAC group. Leaving those two out of the filter keeps her history limited to changes.